# How to lint an advisor tool definition before sending it

A small Python check can catch configuration slips in the advisor tool, the Claude Messages API beta feature (header `advisor-tool-2026-03-01`) that lets an executor model consult an advisor model mid-generation.

```python
OWN = {"type", "name", "model", "max_uses", "max_tokens", "caching"}
GENERIC = {"cache_control", "allowed_callers", "defer_loading", "strict"}
CACHING = (
    None,
    {"type": "ephemeral", "ttl": "5m"},
    {"type": "ephemeral", "ttl": "1h"},
)

def lint(tool):
    problems = [f"unknown key: {k}" for k in set(tool) - OWN - GENERIC]
    if tool.get("type") != "advisor_20260301":
        problems.append("wrong type")
    if tool.get("name") != "advisor":
        problems.append("wrong name")
    if not isinstance(tool.get("model"), str):
        problems.append("model is required")
    if tool.get("max_tokens", 1024) < 1024:
        problems.append("max_tokens below minimum")
    if tool.get("caching") not in CACHING:
        problems.append("bad caching object")
    return problems
```

1. **Compare the constants.** Both `type` and `name` are mandatory, and each has exactly one legal string.
2. **Require `model`.** It holds the advisor's model ID, such as `claude-opus-5-6`, and its rates apply to advisor calls. The linter doesn't test whether that model forms a valid pair with the executor, so verify the pairing separately.
3. **Check the floor.** The per-call output cap `max_tokens` can't go below 1024. Omitting it leaves the advisor model's own output cap in place.
4. **Match the `caching` shape.** A `null` value, the default, means off. The object turns on prompt caching of the advisor's transcript across calls in a conversation. It marks no breakpoint, since the server chooses the cache boundaries.
5. **Let generic keys through.** The four names in `GENERIC` are accepted on any tool definition, this one included. A definition using `cache_control` has not misspelled `caching`, because they are separate properties.